A local and third-party architecture puts lasting limits on Claude Desktop on third-party (3P), where inference runs through a provider the organization configures. Voice mode, sharing between users, Claude Tag, sessions in Anthropic's cloud, and access from mobile or the claude.ai website are absent, and Anthropic lacks the technical ability to add them there. Claude Security is a partial exception, since 3P users get it only as a plugin in the Code tab. The offering that has all of these features is Claude Enterprise.